**What bookkeeping does the math-proof siege judge do for the missing statement?**

In `/math-proof:siege`, the missing statement is the single unproved claim that the proof chain still needs, tracked from round ESC_ROUND on. The judge enters it in the claims ledger as an OPEN line with locator `roundN_plan`, N being the current round's number, when first stating it and whenever the wording changes. On a change it also retracts the OPEN line of the replaced wording. Under "Why it should hold", the judge writes its own sketch of at most fifteen lines. Under "Tried so far", it lists each query already spent on the statement or an earlier wording, giving the locator, the approach and what it yielded.